**Conversations missing from the OpenTelemetry collector**

An administrator of Claude Desktop on third-party platforms (3P) might notice that the inference provider received requests for a conversation of which the OpenTelemetry collector has no record. One kind of chat produces that pattern: the provider receives the same content as for an ordinary chat, connectors receive Claude's calls to them, and the collector is sent nothing at all. That kind is the incognito chat, which users of version 20.10192.0 or later can start after `incognitoChatsEnabled` is set to `true`.